**The identity and model blocks of a Bedrock agent**

The Anthropic Terraform provider, which is in public beta, defines a Managed Agents agent on Amazon Bedrock with the `anthropic_beta_bedrock_agent` resource. Two of the resource's required attributes are nested blocks: `execution_identity` and `model`.

```terraform
resource "anthropic_beta_bedrock_agent" "example_beta_bedrock_agent" {
  execution_identity = {
    aws_role = { role_arn = "arn:aws:iam::111122223333:role/ExampleAgentRole" }
  }
  model = { id = "us.anthropic.claude-sonnet-5-5" }
  name  = "My First Agent"
}
```

The `execution_identity` block names the IAM role that a session of the agent can take when its create-session request names no role. It must contain a nested `aws_role` attribute. Inside `aws_role`, the string `role_arn` holds the role's ARN and can be at most 2048 characters long. The nested schema marks `role_arn` as optional, but Amazon Bedrock refuses a create-agent request that names no role, or an empty one, with a 400 error.

The `model` block has four attributes in three categories. The required one is `id`, the model's inference profile ID, such as `us.anthropic.claude-sonnet-5-5`. The single optional one is `effort`. The other two, `inference_geo` and `speed`, are read-only, so they cannot be set in the configuration.

`inference_geo` is a string giving the geographic region for model inference. When it has no value, requests fall through to the workspace's `default_inference_geo`.

`speed` is a string giving the inference speed mode, and its available values are "standard" and "fast". The default is `standard`. The `fast` mode generates output tokens significantly faster, at premium pricing. Support for `fast` is limited to some models, and an invalid combination is rejected at create time.